**Q: Does the OnePay integration for Claude only show my bank balance?**

No, it covers more than banking. According to OnePay's listing in the Claude marketplace, you can view balances across five kinds of OnePay account: Banking, Credit Card, Pay Later, Invest, and Crypto. The listing also says that OnePay gives Claude real-time access to your data, so that you can review your financial life in one place. A person who holds a OnePay bank account, a credit card and some crypto could therefore ask Claude about all three balances through the same connection.